The Tella connector, listed in the Claude marketplace, handles the final steps of a video project in Tella, a recording and sharing tool. Under a key feature that the listing names "Share and ship," a user can set thumbnails, add collaborators and export finished videos. All three actions can be done without leaving Claude.